**Answering a question in the AskUserQuestion HTML previews demo**

The AskUserQuestion HTML previews demo, a branding assistant built on the TypeScript Claude Agent SDK, gives the user two ways to respond when Claude calls the `AskUserQuestion` tool. One is to click a card, where each card stands for an option. The other is to type a free-text answer in the input below the cards. The browser then sends the label back to the server over WebSocket, where the pending `canUseTool` callback is waiting for it. The demo returns one label per pick.